**A finished session doesn't protect its files from an egress change**

Even a session that ended earlier loses its `/workspace` contents, with no way back, when an existing self-hosted Claude Managed Agents install on Kubernetes has its internet access blocked. Wait until active sessions are done, copy out anything worth keeping, and remove the earlier sessions' sandboxes. Only after that, roll out `egress.mode: closed` with this command:

```bash
helm upgrade cma kubernetes/chart --namespace cma -f cma-values.yaml --wait
```

If the sandboxes have never been installed, put the `closed` settings in `cma-values.yaml` and run the normal chart installation:

```bash
helm install cma kubernetes/chart --namespace cma -f cma-values.yaml --wait
```